**Q: Our internal API validates the tokens that agents present, and it blocks certain callers by `sub`. Is anything needed there for the self-hosted Claude Managed Agents upgrade from 0.17.0?**

Yes. A service that verifies agent tokens needs its rules updated for the new claims when you upgrade from 0.17.0 or earlier. If you leave the rules alone, a deny rule written against `sub` lets tokens through, so callers that you intended to block get in.

Look at what your service trusts as well. If it relies on session metadata in headers or agent tokens, note that in 0.20.0 someone with the `developer` role can set that metadata to pose as another person. Keep that role for people you trust.